**Narrowing a list of reconciliation gaps**

To narrow a long list of gaps, a user can type search text, choose a direction of All, Positive or Negative, or pick a platform from a list that fills itself automatically. Whichever control changes, the pill showing "X items" refreshes its count in real time. Dismissing a modal takes either the ESC key or a click outside it, on the overlay. These behaviors belong to the HTML dashboard that the TRES Finance plugin for Claude Code produces with its tres-recon-gaps skill.